**Does my override file need to be listed too?**

*Question:* Compose deployment of self-hosted Claude Managed Agents, with an egress file, an override file and our own project name. What do I export before upgrading? Just the egress file?

*Answer:* When a stack uses extra Compose files, `COMPOSE_FILE` has to list every one of them. That includes the base `docker-compose.yml` and any `docker-compose.override.yml`, so naming only the egress file falls short. For a stack with the base file plus an egress file, the command is:

```bash
export COMPOSE_FILE=docker-compose.yml:docker-compose.egress.yml
```

Add `docker-compose.override.yml` to that colon-separated list in your case. Because your stack has a custom project name, also export that name as `COMPOSE_PROJECT_NAME`. Both exports belong in the terminal where you run the upgrade's Compose commands.